**Storage consent for an exact set of production eval cases**

Storage consent is part of approving an eval's inputs whenever those inputs came from a Claude application's production data. At the same review where the owner judges whether the cases are representative, they also confirm being comfortable with this exact set living in the app's repository. The confirmation concerns the specific cases in front of them, which is why it is asked once the set has been assembled and shown.